**Briefing: what the TinyFish plugin for Claude is used for**

TinyFish gives Claude a cloud browser and a web agent. Its Claude marketplace listing describes the uses below.

*Collecting data.* The listing names web scraping and data extraction behind logins and navigation. It also names scraping tables, app reviews and local businesses for lead generation, and scraping public social media profiles and posts. Pulling live data from web apps and taking website screenshots are on the same list.

*Research and records.* Public records search, trademark search, and research across many sources are common uses. For reading, TinyFish's fetch tool turns a web page into clean, token-efficient content, JavaScript-rendered pages included, and lets Claude read, summarize, or scrape up to 10 URLs at once.

*Accounts and paperwork.* The listing says TinyFish logs in to websites and account portals, navigates pages, and clicks through multi-step workflows. It fills out and submits web forms, online applications and job applications, and it extracts structured data that only appears after real page interaction. Downloading invoices, receipts and billing statements from a customer portal is another named use.

*Shopping and listings.* One web agent task can run in parallel over many sites. That supports comparing prices, checking product availability and stock availability, and gathering ecommerce product data as well as product, job and real estate listings.